**Q: I always thought a Claude API federation rule was tied to exactly one workspace, so my script only reads `workspace_id` after an update. Is that enough?**

No, a rule can be enabled for more than one workspace. The object returned by the beta Update Federation Rule endpoint (`POST /v1/organizations/federation_rules/{federation_rule_id}`) shows enablement through three fields: the boolean `applies_to_all_workspaces`, the single string `workspace_id`, and the string array `workspace_ids`.

```json
{
  "applies_to_all_workspaces": true,
  "workspace_id": "workspace_id",
  "workspace_ids": ["string"]
}
```

When `applies_to_all_workspaces` is true, the rule covers every workspace in the organization, including ones created later. Sending `workspace_id` in an update is rejected with 400 if the rule is enabled for more than one workspace. Use the `/federation_rules/{federation_rule_id}/workspaces` sub-resource for that case.